**Spending and cost visibility in the Anthropic Python SDK**

An organization that watches its Claude costs works with three kinds of tooling in the Anthropic Python SDK: reports on what was used and spent, spend limits that cap spending, and billing errors that explain a refused request. Each changed in October and November 2026.

Reporting was reorganized in version 2.2.0 (2026-10-23), which added usage and cost reports by dimension and marked the older reports as legacy. Version 2.7.0 (2026-11-09) let those reports be filtered and grouped by parent organization, and version 2.15.0 (2026-11-30) added error codes for cost report size limits.

Spend limits changed in smaller steps. From version 1.15.0 (2026-10-15), a Console organization's usage-tier spend cap came back as a read-only spend limit. Version 2.0.0 (2026-10-21) extended the list operation with the `usage_tier` scope type and a `workspace_id` filter. Then version 2.4.0 (2026-11-02) added generally available (GA) methods for spend limits, together with GA methods for analytics and for RBAC (role-based access control).

Billing received its own release in version 2.10.0 (2026-11-17). It added the `billing_policy` request parameter, with beta support only. The same release introduced the `contract_spend_limit_reached` error code for messages, the `user_profile_billing_not_authorized` error code, and error codes for linked billing refusals.

For a new cost dashboard, the reports by dimension are the ones not marked legacy, and version 2.4.0 is the earliest release with the GA spend limit and analytics methods.